**Q: We set up our own OpenTelemetry collector for Claude for M365 a while back. Is it any use when someone reports that Excel crashed mid-request?**

Yes. A custom OpenTelemetry collector configured for Claude for M365 can hold traces, which are records of what Claude did in each turn, and they include steps that failed. Ask the user for the time of the problem, then search the collector for traces at that time.

The collector is the last record in the investigation order. It follows the user's report and transcript, Reliability Monitor, Event Viewer, Windows Error Reporting files, and the Office Telemetry Log. Those Windows and Office records exist on Windows only.